An energy audit service generates long building reports with `claude-opus-4-8`. In one run, Claude wrote the sections on insulation and lighting, about half the report, and then refused. The developer expected the backup model to carry on at the heating section and left the first half on screen, waiting.

The service enables Resumable Messages, a Claude API beta under which another model might take over a refused turn. That model sees text from the refused output only when a tool result comes after it. No tool result followed the half-written report, so the model taking over doesn't see it and begins the text again after the `fallback` block that marks the handover.

The service should take the first copy off the client's screen and show the new text. In `messages`, the first copy's complete blocks stay as received, and later requests keep the `resumption-2026-10-08` beta header.